The owner of a laundromat chain has a machine-maintenance agent whose script does two chores with the chain's own key: it looks up how a run is going, and it throws away stored notes about retired dryers. The lookup works and the cleanup is refused.

Both results are expected on Claude Managed Agents (beta). The script runs in a cloud sandbox with `limited` networking, and its key belongs to the session's organization, which is the Claude organization that runs the session, all workspaces included. With such a key, reading a session is not affected by the Claude API restrictions on limited sandboxes. Deleting a memory store still fails, because some calls fail with a key from any organization.

No choice of key rescues the delete. The read can stay where it is, and the call that deletes the memory store has to move out of the sandbox.